A CloudFormation stack or Terraform folder serves a single bucket in Enterprise Frontier Safeguards (EFS), Anthropic's beta Zero Data Retention offering for Claude. EFS writes safety data to customer-owned storage, a bucket in your cloud account, and one AWS account can have more than one such bucket connected. To connect another, give it a CloudFormation stack of its own or, if you use Terraform, a folder of its own.